**Q: I thought Claude Desktop just ignored a read-only workspace folder entry when its variable wasn't set. Now all of `~/Work` is read-only on some machines. What changed?**

Claude Desktop v3.6556.1 (2026-10-22) stopped ignoring such entries. In `allowedWorkspaceFolders`, a read-only entry whose `%VAR%` is unset or unsupported on a device makes the folder holding the variable read-only. For `~/Work/%X%/a`, that folder is `~/Work`. If the entry starts with the variable, every allowed folder becomes read-only. On an SSH host, any `%VAR%` counts as unsupported.

One exception remains: a variable that only another operating system sets, such as `%APPDATA%` on macOS or on an SSH host, still leaves the entry without effect there. Look for a read-only entry under `~/Work` with a variable that the affected machines don't set.